**Testing a server with sender-constrained tokens**

Leila's team is adding proof-of-possession tokens to its MCP server, and she needs a client that will actually request them. She was about to write a throwaway test client.

The MCP Inspector can request DPoP-bound tokens (sender-constrained tokens, RFC 9449), as defined for MCP by the experimental DPoP extension. The option is off by default and is set per server, so she enables it for this one server in whichever client she uses:

| Client | How to turn it on |
| - | - |
| Web | **Use DPoP (sender-constrained tokens)** in Server Settings → OAuth Settings |
| CLI | `--dpop` |
| mcpdo | `mcpdo connect --dpop` |
| TUI | **X** on the Auth tab |
| Catalog file | `"oauth": { "dpop": true }` |

If the authorization server ignores the proof and returns Bearer tokens, it is unaffected by the setting.